"Why did our old server sit on an open connection for the whole report job?" asks Priya, a new hire reading legacy code for a Model Context Protocol (MCP) server that builds sales reports.

The answer lies in the problem that motivated SEP-1699, a proposal created on 2025-10-22. At that time, the MCP Streamable HTTP transport spec did not allow a server to close a connection while it was computing a result. Unless the client disconnected, the server had to maintain a potentially long-running connection. Priya's predecessors were following that rule. SEP-1699, "Support SSE polling via server-side disconnect", addressed it by letting a server close a server-sent events (SSE) connection once it has sent an event ID. The proposal is Final and historical, so she confirms today's rules in the current MCP specification before refactoring.